The server timeout has two possible outcomes for a streaming Claude Messages API request that enables Resumable Messages (beta). In one, the stream ends with a stop reason, and it can be resumed if the `message_delta` event has a resumption token. In the other, the server timeout ends in a `timeout_error` instead. A client that enables the beta should be prepared for both and should check `message_delta` for the token before trying to resume.